**Q: What am I supposed to tell the AI about my class in the "Mapping Your Teaching Context" exercise? And can I talk about my students?**

You can describe your students, as long as you protect their personal data. In this Lesson 1 exercise from Claude Academy's course on teaching AI Fluency, begin by saying that you are an educator preparing to teach the AI Fluency Framework, then cover these points with Claude or your preferred assistant:

- Essential information about your teaching situation and course details.
- Your students' backgrounds, their typical experience with AI and their motivations for learning.
- Constraints you face, such as limited class time, technology access or institutional policies.

From there, explore your students' likely strengths and challenges, what success would look like, and the resources and support you have.